**Q: Is there a surcharge for the 300k extended output beta on Claude batches? I'd guess tokens past 128,000 cost more.**

There isn't one. Extended output, the beta that lets a Message Batches API request produce up to 300,000 output tokens through the `output-300k-2026-03-24` header, is billed at standard batch pricing.

Standard batch pricing is 50 percent below standard Claude API prices, and the discount covers all usage: input tokens, output tokens and any special tokens. A book-length draft generated by Claude Opus 5.5 in a batch therefore gets the same half-price treatment as a short batched summary from that model.